Running `claude mcp list` in a freshly cloned repository, Aiko sees a server marked as pending and concludes it won't start until someone approves it. Then her `claude -p` run in the same folder connects to it without a word.

Both observations are correct. In a `claude -p` or SDK session in a folder that was never trusted, Claude Code connects the MCP servers in `.mcp.json` without asking, whether they're approved or not, while `claude mcp list` in that folder still reports such a server as pending. The pending label therefore doesn't mean a non-interactive run will leave it alone.

The SDK adds one condition: it loads these servers only when `settingSources` includes project settings. For the command line, Aiko can keep the project's `.mcp.json` out of the run with:

```bash
claude -p --setting-sources user
```